Two cleanup requests reach a veterinary clinic chain's platform engineer on the same day. The pharmacy team wants to keep Claude in its Slack channel but run it without code review. A closed branch's channel should disappear entirely.

Anthropic's Terraform provider handles these differently. It calls the Claude Tag API, which manages Claude's settings in Slack and is in beta for Claude Enterprise organizations only.

For the pharmacy channel, a `removed` block ends Terraform's management and leaves the channel in Claude Tag:

```hcl
removed {
  from = anthropic_beta_claude_tag_slack_channel.pharmacy

  lifecycle {
    destroy = false
  }
}
```

For the closed branch, the engineer destroys the `anthropic_beta_claude_tag_slack_channel` resource. That removes the channel from Claude Tag and deletes its settings, sessions, memory, and other Claude Tag data. The removal can't be undone, and because the resource has deletion protection, it takes two applies.